The cash-flow-snapshot skill in Anthropic's small-business plugin is read-only, so there is no approval gate before Claude generates the forecast. After delivery, Claude gives the user this reminder: "This forecast is based on [sources listed]. It is not a substitute for accounting advice — verify with your bookkeeper before making financing decisions." The bracketed part is filled with the data sources that the forecast used.